**Retrieving a CRC participant identifier code**

An app that fetches a participant identifier code from Zoom's Conference Room Connector (CRC) works with the granular OAuth scopes `crc:read:participant_identifier_code:admin` and `crc:read:participant_identifier_code:master`. The `crc` prefix marks the product and `read` marks the action. The partner-built Zoom plugin in Anthropic's knowledge-work-plugins repository lists both scopes against the endpoint named "Get participant identifier code".